A returning client brings Lena a fresh renewal, and she would like to give it the same short name as the engagement she closed for that client earlier.

The matter-workspace skill in the regulatory-legal plugin of Anthropic's claude-for-legal repository calls that short name a slug. Slugs are lowercase with hyphens, as in `acme-msa-2026`, `zenith-renewal` and `vendor-xyz-nda`.

When someone runs `/regulatory-legal:matter-workspace new <slug>`, the skill tells Claude to confirm first that the slug is not already present in `matters/` or in `matters/_archived/`, where closed matters are kept. If it has been used, Claude is to ask the user for a different one. Since the check covers archived matters, Lena's old name is still taken even though that engagement is closed, and she needs a new lowercase, hyphenated slug.